Two brothers run a small woodworking shop on Etsy and split the chores: one builds and packs, the other handles buyers and reports. They want to know whether a single add-on for Claude covers both halves of the job.

The Order Management for Etsy plugin in the Claude marketplace includes six skills, each a named task:

- `add-tracking` adds tracking numbers or marks orders as shipped, after the seller checks each match.
- `check-personalization` finds missing, unclear or too long personalization text.
- `month-summary` sums up a month of orders.
- `orders-to-ship` shows open orders, the most urgent first.
- `packing-list` makes a packing list or a production list.
- `where-is-my-order` answers buyers' delivery questions using the real order status.

The brother at the workbench would lean on `orders-to-ship`, `check-personalization` and `packing-list`, while the other would use `add-tracking`, `where-is-my-order` and `month-summary`.